An irrigation-sensor maker wants Claude to reach its firmware code and a few vendor websites. The whole engineering Slack workspace needs one set of access, and the field-support channel needs another. A developer hopes to manage each set as a single named thing.

A Claude Tag Bundle fits. Claude Tag is Claude working as a Slack teammate, and a Bundle is a named set of access to your tools. The Claude Tag API, a beta limited to Claude Enterprise organizations, attaches a Bundle to a workspace or to a channel. One Bundle can go on the engineering workspace and another on the support channel.

The API also edits a Bundle's instructions, GitHub repositories, loaded plugins, service credentials, and allowed or blocked domains. Those changes need an Enterprise Admin API key with `write:claude_tag` in addition to `read:claude_tag`.